`Content-Type` and `anthropic-version` are the two Claude API headers that are marked required and have a fixed value on raw HTTP requests. `Content-Type` is set to `application/json`, matching the JSON request body. `anthropic-version` is set to `2026-10-21`, the API version. The values of the other documented headers vary: `x-api-key` holds the developer's own key, `anthropic-beta` holds beta feature IDs and `anthropic-workspace-id` holds a `wrkspc_...` ID.

```bash
-H "Content-Type: application/json" \
-H "anthropic-version: 2026-10-21"
```